On his first day, Daniel clones his new team's room booking repository and receives his own key for the booking system. A colleague tells him not to type it into any file in the repository, so he wonders where it goes.

The team shares an MCP server, the program that gives Claude Code its booking tools, through the committed `.mcp.json` file. That file's `env` field contains `"ROOMS_API_KEY": "${ROOMS_API_KEY}"`, which is only the name of an environment variable. Each teammate supplies a personal value. Daniel sets the variable in his shell first and starts Claude Code afterward, with `YOUR_KEY` standing for his real API key:

```bash
export ROOMS_API_KEY=YOUR_KEY
claude
```

The order matters, because Claude Code fills in the key when the session starts. He runs `claude` in the repository's root folder, since the team's entry uses a relative path to the server's file.